The `setup.skip` chart value controls whether a full Argo CD sync runs the setup component of the Claude Enterprise MCP tunnel stack, the component that stores the certificates in a Secret. With your own certificate authority (CA), set it to `true` after the first sync, then sync again:

```yaml
setup:
  skip: true
```

Leave it that way in normal operation. Change it to `false` for a single full sync, and restore `true` afterward, when you have a new CA, a new cluster, a new tunnel ID or domain, or have lost the Secret that the component created.